Consider a tool on Claude Platform on AWS that creates a skill and later inspects it in depth. Creation goes through `POST /v1/skills`, which AWS IAM authorizes with `CreateSkill`. Inspection may touch four `GET` paths: `/v1/skills/{id}`, then `/v1/skills/{id}/versions`, `/v1/skills/{id}/versions/{version}` and `/v1/skills/{id}/versions/{version}/content`. No separate grant is needed per path, because the single `aws-external-anthropic` action `GetSkill` covers all four, content included.